Organizations that have Zero Data Retention, the HIPAA configuration, or customer-managed encryption keys are excluded from Anthropic's pull request review, fix, and approval product. For other organizations, access requires a Claude Team or Enterprise plan, and the repositories must be on GitHub. Anthropic stated these availability conditions on November 23, 2026, when it introduced Claude Ship.